**File references inside a stored thread**

A message thread stores references to files, not their contents. Threads are the Claude Messages API beta (header `message-threads-2026-08-12`) in which the server keeps a conversation so that continue requests include only new messages. The stored conversation still points at each file that an earlier turn used, even though later requests no longer mention it. The developer is responsible for keeping every one of those files available.